For a flow's skill to load in an agent built on anthropics/commerce-agents, it has to sit where the loader looks:

```
skills/<flow>/SKILL.md
```

Unindexed flows in a scaffolded project wait in `skills/_staged/<flow>/`, which goes unread until the directory is moved up a level. Where no copy exists, the skill comes without edits from `shopping-agent/skills/<flow>/` or `merchant-agent/skills/<flow>/` in the reference. One consequence to plan for is that the static prompt changes once the flow is indexed. The commerce-builder command that does this copying or moving is `/add-commerce-flow`.